**Readiness checklist before enforcing Inference hooks verdicts**

Use this list in a Claude Enterprise organization that is about to let its AI security server block traffic. That server is the HTTPS service Anthropic calls before inference runs; it answers allow or deny, in real time, for every governed request and every covered file.

**Configuration** (needs the `organization:manage` permission, held only by the Owner and Primary owner roles)

- [ ] Inference hooks are allowed for the organization.
- [ ] The AI security server is set up and has been tested.
- [ ] Someone has chosen what to check. **Check prompts and tool calls** is on by default, `tool_call` events also need **Validate tool calls**, and `file` events need **Check files**.
- [ ] The way failures are handled has been chosen.
- [ ] The decision to enforce verdicts has been made.

**Server implementation** (the developer's part)

- [ ] The server reads the request schema and replies in the verdict schema, with a per-request reason in `deny_reason` that the user will see.
- [ ] Signatures are verified. Requests are signed according to the Standard Webhooks specification once the organization generates its signing secret.
- [ ] The operational semantics are understood, and the server answers within the verdict timeout (5 seconds by default).
- [ ] An integration pattern has been selected.

**Scope expectations**

- [ ] Stakeholders know that only governed requests, the inference requests behind a user's conversation or session, and covered files receive a verdict.
- [ ] They know that file checks are a beta feature for files that members upload on claude.ai, and that not every upload is checked.
- [ ] They know that a verdict cannot rewrite or redact a prompt.
- [ ] Teams using voice mode know that a small share of tool calls there isn't sent, so Inference hooks shouldn't be the only control for voice.